The Claude Agent SDK, which Anthropic offers for TypeScript as `@anthropic-ai/claude-agent-sdk`, is used to create autonomous agents. Those agents can do four kinds of work: they can understand codebases, edit files, run commands, and execute complex workflows. Developers build them programmatically, and the agents draw on Claude Code's capabilities.